**I sent one Managed Agents session update with a new `agent` and a higher `budget`. It returned 400 and the budget didn't change either. Why both?**

A workflow run was open. In Claude Managed Agents (beta), updating a session's `agent` returns 400 with `error.details.error_code: "workflow_run_open"` while any workflow run (a background execution of the agent's multi-agent program) is open, paused runs included. The request is rejected whole, so other fields sent with it, such as `budget`, aren't applied. To change `agent`, wait until every run has its `workflow_run.status_ended` event, or ask the agent to stop its runs. Updating the underlying agent is still accepted during a run, but the session keeps its own copy, so that edit doesn't change this session's agent.